When Anthropic's single-agent-loop-kit wires a folded subagent into the main agent, it removes the subagent's route from the router and deletes the router rules about it. The system prompt should get shorter as a result, and anything one is tempted to add there probably belongs in the skill. The subagent's code and prompt stay in the repo, unused, until the person says keep. Because the route is already gone, the variant being scored is the system that would be kept.